CLA.md in the GitHub repository anthropics/terraform-provider-anthropic holds the Individual Contributor License Agreement, version 2.2, for the Anthropic Terraform project. The project is owned and managed by Anthropic, PBC, which the agreement calls the "Company". According to the document, the Company must have a signed Contributor License Agreement (CLA) on file from each contributor, indicating agreement with its license terms, in order to clarify the intellectual property license granted with contributions from any person or entity.